**Do message batches require hand-rolled HTTP from Java?**

*I was under the impression that the Anthropic Java SDK only sends single messages, so I planned to write my own HTTP layer for batch jobs. Is that necessary?*

That layer isn't necessary, because the Anthropic Java SDK supports batch processing. The entry point for message batches is the `client.messages().batches()` namespace, which sits beneath the same `messages()` namespace that you use for single requests.

```java
import com.anthropic.client.AnthropicClient;
import com.anthropic.client.okhttp.AnthropicOkHttpClient;

AnthropicClient client = AnthropicOkHttpClient.fromEnv();

// Message batch operations start here
client.messages().batches();
```

The snippet builds an `AnthropicClient` and reaches the namespace without sending a batch request. Existing batches can also be listed and paginated through with the SDK.